**I'm putting together a dashboard for our shopping agent, which runs on Anthropic's commerce-agents packages. What should go on it?**

The commerce-prompt-caching skill in the commerce-builder plugin names four counters worth charting, each broken out per config version:

- cache reads as a share of input
- `elapsed_ms`
- rounds per turn
- blocked `tool_result` events, by gate

Part of the raw data is already emitted by the reference agents. `turn_complete` carries `usage`, which sums the turn's model calls, and `elapsed_ms`, while `log_model_call` writes one line per call with the same counters and that call's own time. Config version matters for the first counter in particular, since changing a field that renders into the prompt is a redeploy and a cache miss on the next request.